**Configuring sessions dispatched from the Claude Code agents dashboard**

Defaults for the permission mode, model and effort of dispatched sessions could be chosen on the command line in Claude Code 2.1.143, released May 15, 2026, using `--permission-mode`, `--model`, `--effort` and `--dangerously-skip-permissions`. Extra directories, settings, MCP configuration and plugin directories reached the dashboard and its dispatched background sessions alike through `--add-dir`, `--settings`, `--mcp-config` and `--plugin-dir`. All eight flags are passed to `claude agents`.